# Decision Guide: Does a System Fall in an Annex III High-Risk Area?

This guide follows the Annex III check in the `/ai-inventory` skill of the ai-governance-legal plugin (anthropics/claude-for-legal on GitHub). Annex III is the EU AI Act's list of high-risk areas. The skill summarizes eight of them and tags the summary for verification against the current text. The check comes after the one for Article 5 prohibited practices.

Compare the use case with each area:

1. **Biometrics.** Does it involve biometric identification or categorization?
2. **Critical infrastructure.** Does it concern digital infrastructure, road traffic, or the supply of water, gas, heating or electricity?
3. **Education and vocational training.** Is it used for access, evaluation, proctoring or monitoring prohibited behavior?
4. **Employment, worker management and self-employment access.** Is it used in recruitment, selection, promotion, termination, task allocation, monitoring or performance?
5. **Essential private and public services.** Does it handle public benefits, credit scoring for individuals, risk assessment and pricing for life or health insurance, or emergency dispatch?
6. **Law enforcement.** Does it involve risk assessment, polygraphs, deepfake detection, reliability of evidence or profiling?
7. **Migration, asylum and border control.** Does it perform risk assessment, travel document verification or examination of applications?
8. **Administration of justice and democratic processes.** Does it involve research and interpretation, or influencing elections?

When an area matches, the skill has Claude set the tier to `high_risk` and note both the Annex III area and its subsection. The matching entry is cited in a one-sentence `tier_basis`, as in the skill's sample record:

```yaml
tier_basis: "Annex III(4)(a) — employment, recruitment selection [verify against current AI Act text]"
```

Without a match, the walk-through moves on to general-purpose AI (GPAI), limited risk and minimal risk.